The bucket name of a deleted customer-owned Amazon S3 bucket shouldn't be reused right away in Enterprise Frontier Safeguards (EFS, in beta). If a workspace has used the bucket and you delete it, don't create it again under the same name while its storage destination is listed. Set up a new bucket with a new name instead.